Someone who would rather skip the App Store search can reach Anthropic's app listing by its direct link, https://apps.apple.com/us/app/claude/id6473753684. That address leads to the listing for Claude for iOS, the same app found by searching for "Claude by Anthropic", and the "Get" button there starts the installation.